**An Admin or Owner can't finish HIPAA setup in Claude**

Holding the Admin or Owner role in a Claude Enterprise organization is not enough to turn on HIPAA. People in those roles can't accept the Business Associate Agreement (BAA) for the organization or finish the enablement flow. The step is reserved for a single role, the Primary Owner, so the way forward is to have that person sign in and do it.